**Q: Do classifier scans show up as `anthropic_access` in the Compliance API feed?**

No. Access Transparency, the feature that writes an audit record to your Compliance API Activity Feed when Anthropic personnel look at your covered Claude prompts and responses, uses `anthropic_access` strictly for human views. Anthropic's automated safety systems and classifiers keep processing your content as part of normal operation, and none of that processing produces an `anthropic_access` event. If a classifier runs on a request and a human reviewer later views that content, the human view is what creates the event. When no person views it, no access event is written. Automated processing can initiate one different event type, the `cmek_preserve` record, when content is preserved.